To see which sessions a Claude Enterprise organization's users ran in apps and agents like Claude Code or Cowork, you first list the sessions and then pull their transcripts. Neither action is open to an Admin API key, because both need a Compliance Access Key. Listing and transcript retrieval are functions of Anthropic's Compliance API.